The `tres-recon-gaps` skill in the TRES Finance plugin for Claude Code lays out a fixed sequence. Claude confirms the target date, optionally filters by asset, fetches the reconciliation gap data (ledger versus on-chain differences), and enriches it with fiat values and on-chain balances. It then renders an HTML dashboard in which every gap row carries two copy-prompt buttons, Plug and Auto-fill. A click copies a ready-to-paste prompt for that gap, the user pastes it into the chat, and Claude executes the action. A data collect closes the workflow once the user is done.